**`mcp_tool_listing` stands in for the server on later turns (beta)**

The `mcp_tool_listing` block, returned after an MCP connector server is added mid-conversation, supplies the tool list for subsequent Claude Messages API requests, so the API doesn't query the server again. Two conditions apply: the assistant message goes back exactly as received, and the request still sends `inline-tools-2026-09-15` along with the `mcp-client` beta header. To choose the list yourself, pin the MCP server's tool list.